**`lost the connection` and `lost the microphone`**

`dictation stopped: lost the connection` is a Claude Code footer message for a tap-mode voice recording, meaning one toggled by taps instead of a held key. It says that the connection to the transcription service closed, or could not be opened again after it failed. `dictation stopped: lost the microphone` points to a different cause: the program recording the microphone, such as SoX or `arecord`, exited or could not start.